Weekly activity of 78% among more than 26,500 people is the usage figure that Anthropic's case study gives for non-engineering teams at Mercado Libre. Adoption started in finance and then reached marketing, HR, legal, compliance, and the business and commercial teams. To answer supplier questions, some procurement teams created Claude-powered agents of their own, with no IT involvement. The product that spread across these teams was Claude Cowork.